A parser for file classifications in Compliance API responses has to learn first whether Anthropic managed to read the Microsoft Purview sensitivity labels at all. One outcome, `found`, puts them in the `labels` list, which stops at 16 entries and may be empty or miss some labels. The remaining outcomes are `not_checked`, `not_applicable`, and `unreadable`. An outcome the parser doesn't recognize counts as `not_checked`. The value to branch on is `type` in `purview_sensitivity_labels`, which is in beta for Claude Enterprise organizations.